**Is human review forced on, forced off, or left open?**

An organization's Workspace Policy may oblige Workspaces that retain inference data to keep human review on, oblige them to keep it off, or permit both. After a policy update, the Claude Compliance API encodes those outcomes as `required_enabled`, `required_disabled` and `optional` respectively. Look for the value in the `type` of the `human_review` field on the `org_workspace_policy_updated` activity in `GET /v1/compliance/activities`; organizations not enabled for this member won't see it.

```json
{
  "type": "org_workspace_policy_updated",
  "human_review": { "type": "required_disabled" }
}
```